**Locating an element by describing it in browser use**

A plain-language description such as `"add to cart button"` is enough to look up elements in the Claude API's browser use toolset (`browser_toolset_20260801`). Your application's executor answers such a lookup with at most 20 matches. Each match is tagged with a reference like `[ref_2]`, following the same format as the accessibility-tree output of `read_page`. The member for this is `find`, and the description goes in its `query` parameter. Leaving out `tab_id` searches the active tab.

```json
{ "query": "add to cart button" }
```